**Is `unrestricted` networking in Claude Managed Agents just a way to let `web_search` and `web_fetch` roam freely?**

It opens more than those two tools. `unrestricted` gives the whole sandbox full egress, meaning outbound network access for the sandbox as a whole, not only the web tools. It is the alternative to `limited` networking, in which the web tools reach only the hosts named in `allowed_hosts`, and it is the option for jobs whose sites can't be listed in advance.

If you choose `unrestricted`, keep secrets and sensitive files out of the sandbox. When you are setting up the environment for someone else, offer this mode with that warning and let them decide. Where the sites are known beforehand, list them in `allowed_hosts` under `limited` networking.